Omitting the MCP allowlist and writing it as `[]` produce opposite results in Claude Code. With no allowlist at all, the default, nothing is blocked by it. An empty array shuts out every server subject to the check, and a list with entries admits just the matching ones. Neither an empty nor a filled list stops the servers that are exempt from the allowlist check. The setting with these three behaviors is `allowedMcpServers`.